**`session_id` after a container restart**

`session_id` identifies a Claude Agent SDK session, meaning one conversation whose prompts, tool calls and results the SDK writes to disk so it can be resumed. In the Docker tier of the Claude Cookbook notebook "Hosting your agent" (May 22, 2026, Python SDK), the result event after the restart reported the value that the turns before the restart had carried:

```
"session_id": "77597263-a169-4236-b3d4-8ec14f90fd2b"
```

The match shows that the server resumed the existing SDK session for `demo-1`, the session name in the request URL, and did not open a new one.